Bugs that bolt.new could not fix in five-plus attempts with previous models were diagnosed by Claude Opus 4.6 on its first try, by the account of one of the company's executives. Quoted in an Anthropic article published February 9, 2026 on pre-launch testing, he added: "The jump in reasoning depth is real." The speaker was Garrett Serviss, who was identified as bolt.new's VP of Marketing.